`npm config set os linux` is the first step when npm reports a platform mismatch while installing Claude Code globally inside WSL (Windows Subsystem for Linux). After setting it, install with `--force`, and leave `sudo` off:

```bash
npm config set os linux
npm install -g @anthropic-ai/claude-code@latest --force
```

This fix concerns only `npm install -g` installs in WSL, so anyone who used Claude Code's native installer can skip it. npm 12 is a separate case: it skips Claude Code's postinstall step by default, and the remedy there is to switch to the native installer or allow that step.